**Showing new users the organization's plugins and connectors**

New users of Claude Desktop 20.3155.0 or later on third-party platforms (3P) may find that their first task is already underway, with Claude presenting the plugins and connectors their organization prepared. It follows the first-start question about their kind of work, and it can happen only when the organization's configuration gives the user a connector, a plugin, or a plugin marketplace. Admins will see requests to their inference provider from it, as from other tasks. This first task is the guided setup.